# Questions about AWS requests that a Claude Tag federated connection can't sign

These answers concern an AWS role connected through Claude Tag's federated agent access, where Agent Proxy signs Claude's requests with the role's credentials.

**Claude can't fetch `checkip.amazonaws.com`, and the reason mentions a missing region. Is there a regional version to use?**

The cause here is different from an ordinary region problem. That host is a public AWS page, like `awscli.amazonaws.com` and `ip-ranges.amazonaws.com`. These pages take no AWS credential and Agent Proxy can't sign for them, so requests fail when the connection's **Allowed hosts** include them, as the entry `*.amazonaws.com` does. Narrow **Allowed hosts** in the **Edit connection** dialog to the service hosts Claude needs. If Claude afterward reports that the page's host isn't allowed, add it as an allowed domain.

**Can Claude query an OpenSearch domain endpoint through the connection?**

No. A federated connection can't reach a host whose only form places the region before the service name, and an OpenSearch domain endpoint is such a host. Send the hostname to Anthropic.

**S3 uploads fail with `chunked signing (<mode>) is not supported through the proxy`. What changes?**

The AWS profile in `~/.aws/config` changes. Ask Claude to make one of two edits and then retry: remove `payload_signing_enabled = true`, or add `request_checksum_calculation = WHEN_REQUIRED`. After either one, the client uploads in a form Agent Proxy can sign. Contact Anthropic if the upload still fails.

**Which of these can an admin and Claude fix themselves?**

The public-page failure is resolved in connection settings and the upload failure in the client profile. The region-first hostname has no fix on your side through a federated connection.